**Q: I thought usage tags in Claude Desktop on 3P only worked on projects. Most of our people just open standalone chats, so are we stuck?**

No. Projects-only is the default, but you can change it for each tag. The optional `chatsAndSessions` field in the `usageTags` setting controls whether users can add the tag to chats, sessions, and scheduled tasks that aren't in a project. It takes `off` (the default), `optional`, or `required`:

```json
{ "name": "client", "chatsAndSessions": "optional" }
```

With `optional`, users may add the tag. With `required`, the first message waits until the tag has a value, although some usage without the tag can still get through. Usage tags are in beta, and this field needs Claude Desktop 19.28495.1 or later. Earlier versions ignore it.